No opt-in step is involved before a safety classifier can stop a streamed Claude response, and no model is exempt. A Managed Agents user meets this behavior in beta on two platforms: the Claude API and Claude Platform on AWS. A Messages API user meets it on those two plus Microsoft Foundry, Amazon Bedrock, Amazon Bedrock (bedrock-runtime), and Claude Models on Google Cloud in both the Anthropic managed and Google managed forms. This always-on behavior of both APIs is called streaming refusals.